Two paralegals are on the phone, both using Claude Desktop on third-party (3P). Ingrid tells Sam to click **Add** next to **Folder** for their case-summary project, and Sam says that his screen has no such thing.

Both are on the project's page, whose layout depends on the Claude Desktop version. The page lists the project's tasks and chats, and has **Instructions**, **Memory**, **Scheduled**, and **Folder** rows. From version 20.3155.0 it also has a **Files** row for adding files to the project.

Sam's version is older than 19.9903.0, so his page has **Context** and **Memory** headings in place of the rows. His project's folders are listed under **Context**, and the **+** beside **Context** does the same job as **Add** next to **Folder**. He clicks that **+** and follows along with Ingrid from there.